**Output styles and CLAUDE.md versus system prompt flags in Claude Code**

Output styles are Claude Code's feature for persistent personas that you can switch between and share across a project. CLAUDE.md is the place for project conventions that Claude should always follow. Each is the choice over the command-line system prompt flags, such as `--system-prompt` and `--append-system-prompt`, for its own purpose. An append flag remains the fit for extra rules such as per-invocation instructions or output formatting.